A grocery delivery app proposes a substitute when a shopper finds an empty shelf. It runs on Claude Haiku 5.5, and the developer wants the suggestion both sooner and cheaper without moving to another model.

Effort is the setting to adjust, as it is Claude Haiku 5.5's main control for speed and cost. In a Messages API request it goes inside `output_config`, and `low` is the cheapest and fastest level. In Python:

```python
import anthropic

client = anthropic.Anthropic()

message = client.messages.create(
    model="claude-haiku-5-5",
    max_tokens=1024,
    output_config={"effort": "low"},
    messages=[
        {
            "role": "user",
            "content": "Suggest one substitute for this out-of-stock item: [item name]",
        }
    ],
)
```

A one-item suggestion is short, which makes it tempting to shrink `max_tokens` to match. That limit should leave room for thinking even at `low` effort, so this request uses 1024.